**Tracking whether members may open local folders in Claude Desktop**

Whether an organization's members can open folders from their own computer in Claude Desktop depends on the "Allow workspace folders" setting. In the Compliance API activity feed, a change to it is reported with an inverted value, which is easy to misread. A `current_value` of true tells you folder access was switched off. False or null tells you it is on, and `previous_value` follows the same rule. The inversion matches the word "disabled" in the update's type, `claude_desktop_workspace_folders_disabled` (`ClaudeDesktopWorkspaceFoldersDisabled`).